**Changing the style of a legal summary**

*My contract summaries from Claude Opus 5.6 are longer and more technical than my readers want. Am I stuck with one summary style?*

You aren't. Claude Opus 5.6 can adapt to various summarization styles, and the prompt is how you steer it. Adjusting the prompt's details lets you guide three things: how verbose the summary is, how much technical terminology it contains, and whether it gives a higher-level or lower-level view of the material.

For your readers, add an instruction along the lines of "Keep each point short, use little technical terminology, and give a high-level overview." A team wanting the opposite could ask for a longer, lower-level summary with more technical terms included.